**Is there any real harm in calling `agents.create()` at the top of my handler? It's simpler, and I figured creating agents in Claude Managed Agents was basically free.**

There are two costs. First, you accumulate orphaned agents: an agent in Managed Agents (beta) is a persisted config, so each invocation leaves another one behind. Second, every invocation pays the latency of the create call and gains nothing from it, since an existing agent could have been reused.

The call that belongs in your handler is `sessions.create()`, which starts a run against an agent that already exists. Move `agents.create()` into a setup script or a guarded block that runs only when no ID is stored, save the returned ID, and have the handler load it on each invocation.